On call for a product she didn't write, Mei gets a ticket saying that the Windows client receives no video session events. She needs an ordered list of things to rule out. The Zoom plugin for Claude offers a five-point diagnostic checklist for Zoom Video SDK callbacks that don't fire on Windows:

1. A message loop exists: look for `PeekMessage` or `GetMessage`, on the same thread that calls `joinSession()`.
2. The loop is running: add logging such as `std::cout << "Processing messages..." << std::endl;`, which should print continuously.
3. The delegate, the object that receives callbacks, is registered: `sdk->addListener(delegate)` must come before `joinSession()`.
4. All delegate methods are implemented: missing pure virtual methods cause a compile error, and a wrong signature means the callback is not called.
5. The SDK is initialized: check the return value of `initialize()`.